What If the Lookout Built This is a Claude marketplace plugin whose review, according to its listing, identifies the leading indicator, the early-warning signal that appears before the damage lands. The review gives two things alongside that indicator. One is its lead time. The other is a trigger that reaches a named person. Lex from SigmaStudioz made the plugin.